Transaction mode in PgBouncer 1.26 or later is a hazard for self-hosted Claude Managed Agents releases 0.18.0 and earlier, which can stall behind it. If your rollback target is one of those releases and your deployment sits behind such a PgBouncer, leave transaction mode. The change is made outside the old release's configuration files, so preparing those files doesn't cover it.